Adding advanced features dramatically faster than would otherwise have been possible is the benefit Anthropic attributes to one team's use of Claude Managed Agents, its API suite for cloud-hosted agents. The features were for collaborative AI agents that take on tasks and draft deliverables alongside humans within projects. The team was Asana's, and the agents, which operate inside Asana projects, are called AI Teammates.